SMS sender IDs can be spoofed, and that matters to Anthropic's iMessage plugin for Claude Code because messages from the user's own number skip its access control. A forged SMS bearing that number would get through the same way if SMS were accepted. The plugin therefore accepts only iMessage by default. Inbound SMS/RCS is switched on with `IMESSAGE_ALLOW_SMS` (default `false`), about which the README warns: "Only enable if you understand the risk."